Priya runs the backend for a logistics firm whose services all live on Google Cloud. She wants her TypeScript service to call Claude through the company's Google Cloud setup, and she is unsure which of Anthropic's npm packages to add.

The package for her is `@anthropic-ai/vertex-sdk`, the Anthropic SDK for Google Vertex. It is a TypeScript/JavaScript library that gives convenient access to the Claude API by way of Google Vertex AI.

Her colleague Tomas is building a side tool that talks straight to Anthropic's endpoint at api.anthropic.com. He needs a different package, `@anthropic-ai/sdk`, which serves the direct Claude API.

The choice follows the route that the requests take. Requests that go through Google Vertex AI use `@anthropic-ai/vertex-sdk`, and requests sent directly to api.anthropic.com use `@anthropic-ai/sdk`.